A product manager sends the legal team a launch deck calling his feature an "intelligent insight engine". The reviewing lawyer still cannot tell what it produces or whether anyone is using it yet.

Section 1, System description, of the default AI impact assessment template in the aia-generation skill (ai-governance-legal plugin, repository anthropics/claude-for-legal) asks for what the system does in "plain English — not marketing". It then records four more facts:

- Model / vendor: who is providing the AI.
- Deployment mode: Assistive, Augmentative or Automated.
- Output type: text, score, classification, recommendation or action.
- Status: Not started, Pilot or Production.

Filled in for the manager's feature, the section would say which vendor supplies the model, which of the three modes applies, whether it returns a score or a recommendation, and whether it is still in pilot. Claude uses this default only when no house structure was captured.